A QA engineer, Dalia, has a script that logs in to a staging server from her laptop but arrives unauthenticated from a Claude Code session. The address starts with `http://`.

The self-hosted Agent Proxy removes a session's own `Authorization` header on plain HTTP, which explains the symptom. It also removes the header:

* on requests to `anthropic.com`, `claude.ai`, `claude.com`, and their subdomains other than `api.anthropic.com`
* on requests to github.com, its subdomains, and the hosts GitHub uses for user content and its container registry
* by default, on requests the proxy adds a saved credential to
* on every request it decrypts, if `Authorization` is stripped

If Dalia reaches the staging server as an allowed HTTPS host, with no saved credential added for it and `Authorization` not stripped, the proxy forwards her script's sign-in to that host.